A task whose score holds steady still gets recorded if its route changed, along with the cost of the new route. A task whose score moved is recorded with a cause drawn from the trace. When there are reruns, the log names the variants, the commit each side ran on, and every task over all reps. Edits to the main agent's prompt and tool list, model-free checks such as unit tests and direct tool calls, and anything skipped or unmeasured are written down too. Anthropic's single-agent-loop-kit asks for these entries in each change block of `skill/templates/PLAN.md`.